A recruiting tool summarizes résumés with Claude, then queries a database inside the callback for each reply. Busy mornings leave those callbacks waiting on the database while other requests slow down.

Callbacks chained with `thenApply` run on the Anthropic Java SDK's completion executor, which also starts async requests and processes responses, and by default has up to 64 threads. When callbacks block, the remedy is to supply an executor through the `completionExecutor` builder method, available in the latest version of the SDK:

```java
import java.util.concurrent.Executors;

AnthropicClientAsync client = AnthropicOkHttpClientAsync.builder()
    .fromEnv()
    .completionExecutor(Executors.newVirtualThreadPerTaskExecutor())
    .build();
```

Virtual threads need Java 21 or later. On an older Java version, the argument becomes `Executors.newCachedThreadPool()`. The executor should belong to this client alone, because closing the client shuts down an `ExecutorService` passed this way.